A QA lead has an hour to find out whether automatic summarizing helps her long interface-testing agent. She wants the smallest possible change first and tuning later.

Anthropic's May 13, 2026 article "Best practices for computer and browser use with Claude" shows how to turn on autocompaction, the beta server-side feature that summarizes the conversation, using API defaults:

```python
response = client.beta.messages.create(
    model="claude-opus-4-7",
    max_tokens=16000,
    betas=["compact-2026-01-12", "computer-use-2025-11-24"],
    context_management={"edits": [{"type": "compact_20260112"}]},
    messages=[...],
    tools=[...],
)
```

When she is ready to tune, the customized version adds two keys to the edit, one for the threshold and one for the prompt:

```python
{
    "type": "compact_20260112",
    "trigger": {"type": "input_tokens", "value": 150_000},
    "instructions": COMPACT_PROMPT,
}
```

The `trigger` starts summarization once input tokens exceed 150,000. `COMPACT_PROMPT` is a string holding her own summarization prompt, which completely replaces the default one.